Ravi, an analyst, looks at a usage row from Claude Code's built-in agents-md mod that shows zero files loaded. He wants to tell whether the plugin stepped aside on purpose or its search failed.

The row is `agents_md_load`, sent at the first context of a load under `claude-md-or-agents-md` and `claude-md-and-agents-md`. It carries six properties: `mode`; `file_count`, the `AGENTS.md` files handed to the engine; `import_count`, their `@` imports; `total_content_length`; `yielded`; and `walk_failed`.

The last two answer Ravi's question. `yielded` records that `claude-md-or-agents-md` stood down for a `CLAUDE.md` of the project's own, while `walk_failed` records a failed walk for the files. Along with the row, the mod sends one `$.telemetry.mark` for the feature `agents_md`, which is `ok`, or `sad` with reason `walk_failed`. Both exist only where the telemetry plugin is seated.